# Troubleshooting: the ClinicalTrials.gov connector is missing in Claude Code

**Symptom.** You want to query the ClinicalTrials.gov clinical trial registry from Claude Code, but the ClinicalTrials.gov connector is not in the list that `/mcp` shows.

**Check 1: Has the connector been set up in Claude?** Connecting it in Claude comes before anything in Claude Code. An individual user does this under Settings > Connectors by finding "ClinicalTrials.gov" and clicking "Connect". On Team and Enterprise plans, an organization Owner adds it from Admin settings > Connectors: "Browse connectors", then "ClinicalTrials.gov", then "Add to your team".

**Check 2: Is Claude Code signed in to the same Claude account?** The account in Claude Code has to be the one you use in Claude. Switch accounts with this command:

```
/login
```

**Check 3: Did you restart?** After signing in, restart Claude Code.

**Check 4: Are you reading the right part of the list?** Run the command again:

```
/mcp
```

The connector belongs in the claude.ai section. If that section doesn't show it, go to the end of the section and select Show unused connectors.

**What the connector provides.** Its six primary tools are `search_trials`, `search_by_sponsor`, `search_by_eligibility`, `search_investigators`, `get_trial_details` and `analyze_endpoints`. A prompt such as "Show me Moderna's active clinical trials and their development phases" is a simple first request once the connector appears.